The International Rescue Committee's Claude pilot began as a test. "We went into this truly as an experiment," said Kristy Crabtree, the organization's global lead of technology for programs. She listed three questions: whether Claude could efficiently generate high-quality visualizations from inconsistently formatted data taken from tally sheets, whether people would trust those visualizations, and whether they would bring them into decision-making around programs.